**Should custom code be labelled as hand-written in the Anthropic Python SDK?**

Someone adding custom code to a generated file in anthropic-sdk-python might want to leave a note saying that the block was written by hand. The repository's guidance says not to, and the same goes for any comment that mentions Stainless. When a contributor is editing a block and finds a comment of either kind in it, the comment should be deleted. CLAUDE.md states this under the label "No provenance comments."